`create`, under `client.beta.organization.claude_tag.bundles.credentials` in the Python SDK, stores a credential in a Claude Tag Bundle from three inputs: a name, the service's hosts and an `auth` object holding the secret. The C# and Go SDKs spell that object `Auth`. The method is part of the Claude Tag API, in beta for Claude Enterprise organizations only. Here the secret comes from an environment variable:

```python
import os
import anthropic

client = anthropic.Anthropic()
secret = os.environ["BILLING_API_KEY"]

credential = client.beta.organization.claude_tag.bundles.credentials.create(
    "capp_011CZkZjLP1cWxj5EtMmdgbq",
    display_name="Billing API",
    allowed_hosts=["billing.example.com"],
    auth={
        "type": "bearer",
        "headers": [{"name": "Authorization", "value": f"Bearer {secret}"}],
    },
)
```